Cloud recordings of Zoom Video SDK sessions can land straight in a customer's own Amazon S3 bucket, so nobody has to download them first. Doing this takes an AWS S3 bucket and a Video SDK account that has the Cloud Recording add-on, and Universal Credit includes that add-on. The feature is called Bring Your Own Storage, or BYOS, and it is described in the Zoom plugin's `build-zoom-video-sdk-app` skill in anthropics/knowledge-work-plugins.